# Troubleshooting Claude Enterprise Custom Roles: Connectors and Models

**A member still uses a connector that you blocked.** Connector permissions are additive across roles, and the most permissive grant wins. The member probably holds a second role that grants the connector. On the role's Connectors tab, look for the warning on that connector's row, which names and links the roles granting it at a different level. Opening a linked role with unsaved edits prompts you to discard them first.

**Claude replies "I don't have a tool for that."** This is expected when a connector is set to "Custom" and the needed tool is "Blocked." Claude only sees granted tools, so a request such as creating a Jira ticket gets that reply instead of an error. Change the tool's row if the role should have it.

**Members can't choose "Always allow" on a write-capable connector tool in Cowork.** An organization setting, **Allow "Always allow" for connector tools**, also controls this. It's off by default, and no role grant overrides it.

**Managed authorization (beta) fails for a connector.** Managed authorization connects members automatically through your identity provider. If the connector also has Individually turned on, Claude tries managed authorization first, and after a failure members can sign in with their own account while the identity provider issue is fixed.

**A model on the role's Models tab can't be switched on.** It's disabled for the whole organization. Turn it on in Organization settings > Models first.

**A Haiku model can't be switched off for a role.** Haiku models are always on.